Back from a trade fair, Nkechi, who sells event sponsorships, has a messy set of notes. For one person she wrote down only a name, for another only an email address, and for a third she saved a LinkedIn URL. She needs enough detail to follow up with each.

All three starting points are accepted by the contact enrichment skill in the Apollo plugin for Claude Code and Cowork. Enrichment means filling out a contact's record, and the skill works from a name, an email or a LinkedIn URL.

According to the plugin's marketplace listing, Apollo returns a full contact card in seconds, containing email, phone, title, location and company details. The listing adds that this holds even for fuzzy lookups where an exact match isn't available. Its sample request is a plain question: "Who is the CEO of Figma?"